**Worked example: a valid transcript request that returns 400**

A developer reads session transcripts through the Claude Compliance API. The session in question is local, meaning that it ran on a user's machine and not in the cloud as remote sessions do. It is also very large. One call to the local session messages endpoint comes back with status 400.

The first hypothesis is the ordinary one. A 400 Bad Request normally says that the server accepted the syntax but rejected a parameter or header, or that the Compliance API is not enabled for the organization. The usual remedy is to fix the cause that the message names and resend. The developer checks the parameters and finds that all of them are valid.

The body supplies the answer. Like any Claude API error, the response has a non-2xx status, a `request-id` header, and an `error` object with `type` and `message`. This one also has an error code, which the developer extracts in Python from the parsed body:

```python
code = body["error"].get("details", {}).get("error_code")
if status == 400 and code == "transcript_page_read_limit_exceeded":
    resend_same_request = False
```

The code shows that a page of the session's transcript is too large to read. This 400 can occur with no parameter error at all, and the same request should not be sent a second time.

The check uses the status and the error code and ignores the message wording, which might change over time. The developer copies the message into the team runbook for human readers, a use for which it is stable enough, and records the `request-id` value to include if the case goes to support.